**Finding out who was turned away at sign-in**

When people try to get into Claude for Government and are refused, the tenant keeps a record of who made the attempt and at what time. One cause of refusal is that none of the tenant's routing rules, which assign people to organizations, covers the person. Tenant administrators find these records under **Rejected sign-ins** on the Identity and access page. To investigate an entry, use its **Test in preview** action, which fills the routing preview with that person's email address.